Teachers using Olga's attendance app inside Zoom keep it open through long school days, and she wants their access renewed on the server when it runs out rather than showing them the permission popup again.

The In-Client OAuth example in the Zoom plugin, part of the zoom-apps-sdk skill in Anthropic's knowledge-work-plugins repository, includes a `refreshTokens` helper for this:

```javascript
async function refreshTokens(req) {
  const { refresh_token } = req.session.tokens;

  const response = await axios.post('https://zoom.us/oauth/token', null, {
    params: {
      grant_type: 'refresh_token',
      refresh_token
    },
    headers: {
      'Authorization': 'Basic ' + Buffer.from(
        `${process.env.ZOOM_APP_CLIENT_ID}:${process.env.ZOOM_APP_CLIENT_SECRET}`
      ).toString('base64')
    }
  });

  req.session.tokens = {
    access_token: response.data.access_token,
    refresh_token: response.data.refresh_token,
    expires_at: Date.now() + (response.data.expires_in * 1000)
  };

  return req.session.tokens;
}
```

The helper sends the stored refresh token to `https://zoom.us/oauth/token` with `grant_type: 'refresh_token'`, using the same Basic client ID and secret header as the original code exchange. It overwrites all three stored values, including the refresh token, with those from the response.